Comment is the control for changing one part of a Claude artifact, such as an interactive tracker that Claude built. Click Comment, click the spot on the page, write the request, and keep Send to Claude checked. A change that affects the whole artifact goes through the conversation instead, with a message like "Group the priorities by owner instead of by day."